`precondition` is an optional attribute of the `anthropic_beta_memory` resource in the Anthropic Terraform provider. It states a condition that the stored memory, a text document inside a memory store, must meet before an update applies. If the memory does not meet it, the request fails with HTTP status 409. Leaving `precondition` out makes the update unconditional.